**Trellis: A Trial Court Plugin for Claude**

The Claude marketplace on claude.com carries a plugin called Trellis, whose full name there is "Trellis - Claude for Trial Court Litigators". As the name indicates, its audience is lawyers who litigate cases in trial courts.

The plugin's central offering is data. According to its marketplace listing, Trellis gives Claude direct access to "the largest state trial court dataset in the U.S." The listing says that this dataset includes four kinds of material: dockets, rulings, verdicts and filings.

The listing ties this access to four kinds of legal work. The first is legal research. The second is analytics on judges and on opposing counsel, meaning the lawyers on the other side of a case. The third is vetting expert witnesses. The fourth is motion drafting, which the listing describes as "grounded in real precedent".

Trellis exposes its functions as named tools, and most of the names carry a prefix that places them in one of two groups. Names beginning with `Search-` belong to the Search group, and names beginning with `Analytics-` belong to the Analytics group. Each group has its own tool for server instructions: `Search-get_server_instructions` and `Analytics-get_server_instructions`. Three general tools sit outside both groups and have no prefix: `get_server_instructions`, `list_skills` and `get_skill`. The name `get_server_instructions` therefore appears three times in the Trellis tool list, once alone and once under each prefix.